**`xhigh` and `max` effort in agentic coding on Claude Fable 5.2**

`xhigh` and `max` are higher effort levels, where effort sets how deeply a Claude model thinks. At levels like these, in an agentic coding product, Anthropic observed Claude Fable 5.2 starting subagents to review its own work. Given the same tasks, Claude Fable 5.1 started no such reviewers. The difference matters for budgeting, since subagents can make up a large part of a session's cost.